**Q: Can someone paste the exact JSON for a failed bash tool call? I've been putting the error in an assistant turn since Claude was the one who asked for the command.**

Move it to a `user` message. With the Claude API's bash tool (`bash_20250124`), the assistant turn holds Claude's request, a `tool_use` block. Your application runs the command, so the outcome travels back under the `user` role as a `tool_result` block, and that includes failures. A timeout looks like this:

```json
{
  "role": "user",
  "content": [
    {
      "type": "tool_result",
      "tool_use_id": "toolu_01A09q90qw90lq917835lq9",
      "content": "Error: command did not finish within 30 seconds",
      "is_error": true
    }
  ]
}
```

The `tool_use_id` carries the `id` of the `tool_use` block you are answering, `content` holds the message, and `"is_error": true` marks the call as failed.